Moving from Claude Opus 5 to Claude Opus 5.5 without specifying how hard the model should work changes the level in use from `high` to `medium` on the Messages API. A request to Claude Sonnet 5.5 or Claude Fable 5.2 left unspecified runs at `high`. Even a matching level name does not promise the same amount of thinking on two models. These differences belong to the effort parameter, whose default varies by model, and they are why an upgrade test includes a fresh effort sweep.